In `ant`, the command-line tool for Claude Platform, the command `ant profile set workspace_id` notes a target workspace in a profile's config and does nothing to the token that the profile already holds. A profile is the named record under which `ant` stores a sign-in, and a token from an interactive sign-in is scoped to one workspace at most.

```bash
ant profile set workspace_id wrkspc_01... --profile other-ws
ant auth login --profile other-ws
```

The second line mints a token for the newly recorded workspace. It also makes `other-ws` the active profile, as any sign-in that names a profile does.